Dmitri, a data analyst at a retail chain, keeps a hand-typed spreadsheet of the bots in his company's Claude API organization. He wants to fill the rows from live data and needs to know which columns he can expect.

The Claude API's Get Service Account endpoint, `GET /v1/organizations/service_accounts/{service_account_id}`, returns one service account, a named non-human identity, by ID. Its example 200 response contains eleven fields: `id`, `archived_at`, `archived_by_actor_id`, `created_at`, `created_by_actor_id`, `description`, `name`, `organization_role`, `type`, `updated_at` and `updated_by_actor_id`. Timestamps in that example look like `"2024-10-30T23:58:27.427722Z"`.

Dmitri can give each field a column and call the endpoint once per `svac_...` ID. Each call needs an OAuth access token with the `org:admin` scope, from `ant auth login --scope org:admin` or a workload identity federation rule; Admin API keys are not accepted.